**What goes in the organization slot of the URL?**

Per-organization endpoints of the Claude Compliance API need an identifier in their path:

```
https://api.anthropic.com/v1/compliance/organizations/91012d09-e48b-438e-a489-1bebfd8fa6f9/users
```

The same string appears as `organization_uuid` on that organization's Activity Feed, chat, project, and session records, which makes it a direct join key with no conversion step. It originates in the `uuid` field that List organizations returns, the canonical identifier for downstream lookups.